Traces or HTTP mocks that quietly stop seeing Claude API requests after moving the Anthropic Python SDK from 0.x to v1 have a common cause: the tool patches the `httpx` package, while v1 sends its traffic through `httpx2`. Affected examples include `respx`, `pytest-httpx`, `vcrpy`, Sentry's `httpx` integration and OpenTelemetry's `HTTPXClientInstrumentor`. One call fixes them together, provided it comes ahead of every `httpx` import; otherwise it raises a `RuntimeError`. Applications put it first in the entry point, and a library should never call it for its users. That call is `httpx2.alias_httpx()`.

```python
import httpx2

httpx2.alias_httpx()

import httpx  # this is now the httpx2 module
```